**Q: When I leave a background session running in Claude Code, where does its work end up? And does a forked session edit my current checkout?**

Claude Code 2.1.221 changed both behaviors. Background sessions now commit and push to preserve their work, and they open a draft PR only when the task calls for one. They follow the git instructions in your CLAUDE.md, and they always end by reporting where the work lives.

As for forking, a session created with `/fork` makes a new worktree of its own. Before 2.1.221, a forked session worked in the original session's checkout.